Dictation and icon search are unavailable to one group of Claude for M365 users who sign in with a Claude account. For the same group, attached files aren't uploaded to Anthropic, and `api.anthropic.com` receives none of their diagnostic traces from the add-in. The group consists of members whose organization manages the add-in from the Enterprise Admin Console.